The `token_lifetime_seconds` field sits on the Workload Identity Federation rule and caps the lifetime of the Anthropic access tokens that an Idira Secure Workload Access (SWA) workload receives in exchange for its JWT-SVID (SWA's short-lived identity token). It is not the only factor that limits that lifetime. It is also distinct from the SWA trust domain's `jwt.token_ttl`, which governs how long the JWT-SVID lasts. This excerpt from a rule sets 600 seconds:

```json
"oauth_scope": "workspace:developer",
"token_lifetime_seconds": 600
```